# Troubleshooting: Learning Materials for Claude Prompting

**Problem: The GitHub tutorial's advice conflicts with the Claude docs.**
Anthropic's interactive tutorial at `anthropics/prompt-eng-interactive-tutorial` on GitHub was written for Claude 3 models. It is rich in examples and covers the fundamentals of prompt engineering, but on any point where it differs from the Claude docs page "Prompting best practices," follow that page.

**Problem: The full tutorial is more than the learner wants.**
Try the Google Sheets prompting tutorial. It delivers a lighter-weight version of the prompt engineering tutorial in the form of an interactive spreadsheet.

**Problem: The learner needs tuning advice for a recent Claude model.**
Go to "Prompting best practices." That page carries model-specific tuning guidance for Claude's latest models and serves as the living reference for every Claude prompting technique, which is why it is the suggested first stop.

**Problem: The learner wants general skills, not only Claude-specific techniques.**
Read the blog post on best practices for prompt engineering at claude.com/blog/best-practices-for-prompt-engineering, which addresses the wider craft.

**Problem: After studying the materials, prompt edits still do not fix a failing eval.**
An eval is a test of output against a success criterion. Check whether that criterion is one the prompt controls, because prompt engineering is not the best solution for every criterion or failing eval. When the miss concerns latency or cost, for example, switching to a different model is sometimes the easier fix.